Ivan's build machines are shut off at a fixed age, and he wants the Claude coding sessions on them wound down beforehand. His first attempt used a hard-coded timestamp set one minute before shutdown, and long tasks were still cut short.

He runs Claude Code self-hosted runners, the processes that execute cloud sessions in a self-hosted environment (public beta on Team and Enterprise plans), with the `--retire-at` flag. The gap between the retire time and the moment the host stops has to be long enough for three things added together:

* typical turns finishing
* the runner's wait for background tasks
* the shutdown time logged at startup, such as `This runner needs up to 80s` at default settings

One minute doesn't cover even the last item. Ivan should also drop the hard-coded value and compute the retire time at each launch, for example `date +%s` plus the runner's intended lifetime.